Pasting a key into a SIEM forwarder's configuration, or committing it to source control, is the wrong way to supply credentials to a Compliance API integration. Use a secrets manager, as you would for a production database login. The rule covers Console Admin API keys and Compliance Access Keys. The risk is clearest in two Compliance Access Key scopes. Irreversible deletion of chats, files, projects and code artifacts comes from `delete:compliance_user_data`. Visibility into all chats, files, projects and session transcripts across the covered organizations, even those unseen by the primary owner, comes from `read:compliance_user_data`.